**Meta block layout in k12-check-for-understanding**

The file `references/math.md` belongs to the `k12-check-for-understanding` skill in Anthropic's `k12-teacher-skills` GitHub repository. That skill builds a 1–3 item formative check for a math standard. The file tells Claude to give each check a meta block, a set of labeled rows describing the check, with six rows in a fixed order: `Standard`, `Grade`, `Rigor`, `Learning goal`, `Prerequisite standards` and `Leads to`. The templates for the block are kept in a separate file, `references/output.md`.